A plant controller notices that the shop's senior estimator spends whole mornings copying part numbers and dates out of customer emails before any pricing begins. He asks whether a tool exists for that step alone. The customer-inquiry-intake skill in Anthropic's Claude for Manufacturing plugin targets it, by extracting the contents of requests for quotation (RFQs) into an intake form.

The skill's reference file, arrival-formats.md, gives the reason it exists: "There is no standard format, and that is exactly the problem this skill exists to solve." The file also describes the extraction as mechanical, high-volume work that is "currently done by the most expensive person in the department." So that the estimator can verify the result without re-reading the package, every extracted field carries the file and page it came from.